**`access_denied` even when the role is right**

`access_denied` can reach an app whose approver does hold an Admin or Billing role. In Claude Platform OAuth linked billing (beta), the approval page also has no organization to offer in three other cases:

- The app is live, and the organization that owns it is the person's only one.
- Every organization the person has is of a kind that can't link.
- The user profile the app sent is linked to an organization the person can't approve for. This case might return `user_profile_already_linked` instead.

The error is sent when the person clicks the button that returns to the app.